# Worked Example: Reading a `hover` Tool Use Block from the Messages API

The `hover` action of the Claude Messages API browser toolset moves the cursor to a coordinate or element without clicking. A call to it takes the form of a `BrowserHoverToolUseBlock`. The example below uses a made-up `id` and leaves the `caller` field out for brevity.

```json
{
  "type": "tool_use",
  "id": "example_id-1",
  "input": {
    "target": {"type": "ref", "ref": "ref_7"}
  },
  "name": "hover",
  "toolset_name": "browser"
}
```

**The outer fields.** The `type` is `"tool_use"` and the `toolset_name` is `"browser"`. The `id` must match `^[a-zA-Z0-9_-]+$`, which admits letters, digits, underscores and hyphens. `BrowserHoldKeyToolUseBlock`, `BrowserJavaScriptExecToolUseBlock` and `BrowserKeyToolUseBlock` are laid out the same way; each has its own `input` type, and their `name` values are `"hold_key"`, `"javascript_exec"` and `"key"`.

**The field not shown.** A full block also has `caller`, of type `ToolUseCaller`. It tells which party invoked the tool call: either the model directly, or a server tool on the model's behalf.

**The target.** The `input` is a `BrowserHoverInput`, and its `target` is a `BrowserClickTarget`, meaning a viewport coordinate or an element reference. This call uses a reference, which comes from a prior `read_page` or `find` result. References are scoped to the tab that produced them and become stale after navigation or a major re-render. The coordinate form gives pixels from the left and top edges of the viewport:

```json
{"target": {"type": "coordinate", "x": 120, "y": 340}}
```

**The tab.** No `tab_id` appears here, so the cursor moves in the active tab. That field is an optional string or null, and the inputs of `hold_key`, `javascript_exec` and `key` accept it with the same default when it is omitted.